**Writing new text to a memory, or leaving it alone**

Up to 102,400 bytes (100 kB) of UTF-8 text can be sent as the new text of a memory in a Claude API memory store, a beta feature. The text goes in the `content` field of an Update a Memory request body, a field that is optional and typed as a string or null. Some updates shouldn't touch the text at all. A rename-only request, for example, drops the field, and the memory keeps its existing content:

```json
{"path": "/notes/deploys.md"}
```